`supplier-quote-request` is a skill in Claude for Manufacturing, a plugin in the anthropics/claude-plugins-official repository. Its work begins after the package for suppliers has been released. From there it runs the supplier loop: one email per supplier, chases, restatement requests, a comparison of the bids and a recommendation. The plugin's shared `approval-gates.md` file, which sets out what a user's yes covers, names two edges that matter in this loop. One is the send gate, which governs emails to suppliers, and the other is the selection record, which governs how the buyer's choice is captured.